Someone who opens an incident log cold, whether a teammate or a new Claude session, needs the current state quickly. Anthropic's On-Call Kit aims to deliver it within the first five lines of the file. One summary line is placed above all the entries, and Claude is instructed to refresh it each time it adds an entry, so the summary stays current. The entries beneath run from newest to oldest. This summary line is the "Status:" banner of `lessons.md`, which the template treats as the log's resume point.